`web_fetch`, the tool Claude uses to retrieve webpages and PDF documents, delivers the fetched web content in the API response. Its eligibility for zero data retention (ZDR), which has restrictions for Covered Models and for versions from `web_fetch_20260209` onward, comes with a warning about the websites being read. Their publishers might retain request data, such as fetched URLs and request metadata, according to their own policies.